A bioinformatics researcher runs several Claude Code sessions in the background. Most are disposable, but one follows her main analysis pipeline, and she wants it to still be there after a long afternoon in the lab.

The answer is to pin that session. In the `claude agents` view, `Ctrl+T` pins a background session:

```bash
claude agents
```

Claude Code 2.1.147 gave pinned background sessions three behaviors. They stay alive when idle. They are restarted in place to apply Claude Code updates. Under memory pressure, they are shed only after non-pinned sessions.

The third behavior is an ordering and not a guarantee. If memory runs short, the unpinned sessions go first, and a pinned session can still be shed after them. For the researcher, pinning the pipeline session with `Ctrl+T` means that her disposable sessions are dropped before it.